**I really don't want to set up a bundler for a tiny widget. How does the HTML for an MCP App get the SDK's client code?**

Load it from a CDN. The HTML for an MCP App (interactive UI your MCP server renders in a Claude conversation) can be ordinary markup plus one module script that imports `App`, the MCP Apps SDK's browser client:

```html
<script type="module">
  import { App } from "https://unpkg.com/@modelcontextprotocol/ext-apps@1.7.5/dist/src/app-with-deps.js";
</script>
```

The bundle is prebuilt, so your project needs no bundler. If you change the installed `@modelcontextprotocol/ext-apps` version, change the version in the `unpkg.com` URL to match. The UI resource's `csp` setting must also list `https://unpkg.com` in `resourceDomains`, or the sandbox blocks the import. For production, serve the script from your own origin or bundle it into the HTML.